The native Cowork carousel is how the canva-creator skill in Anthropic's small-business plugin presents a calendar row's design candidates. It renders the Canva autofill result directly, using the connector's authenticated session. If the carousel doesn't render or one position is broken, the skill embeds the permanent export PNG URLs instead. The final fallback is a link to the design's Canva edit URL:

```
https://www.canva.com/d/{design_id}
```

The `design.canva.ai` thumbnail URLs from autofill responses are never re-embedded.